# Briefing: what the Zoom web meeting skill tells Claude to do

**Where it lives.** `zoom-meeting-sdk-web` is a skill at `partner-built/zoom-plugin/skills/meeting-sdk/web/SKILL.md` in the anthropics/knowledge-work-plugins repository on GitHub. It belongs to the partner-built Zoom plugin and deals with embedding Zoom meeting capabilities into web applications through the Zoom Meeting SDK for Web, SharedArrayBuffer setup included.

**How it is marked.** The skill carries the setting `user-invocable: false`. Its trigger phrases include "embed meeting web", "web meeting sdk" and "javascript meeting"; the framework phrases "meeting in react", "meeting in nextjs", "meeting in vue" and "meeting in angular"; and the terms "component view", "client view" and "sharedarraybuffer".

**Its hard routing rule.** Suppose a user asks for a custom video interface for a Zoom meeting inside a web app. The skill directs Claude to Meeting SDK Web Component View, the SDK's embeddable option, and away from Video SDK. The exception is a user who is explicitly building a non-meeting session product. Component View yields a custom UI for a real Zoom meeting, whereas Video SDK Web yields a custom UI for a video session product that is not a meeting.

**Its optional gate.** For environments where the first join is unstable, the skill describes a preflight check with Zoom's Probe SDK, run ahead of `ZoomMtg.init()` or `client.join()`. The check has three stages: run the permissions, device and network diagnostics; apply a readiness policy whose outcomes are `allow`, `warn` and `block`; and proceed to the Meeting SDK join only on `allow` or on a `warn` that has been approved.